Kitchen remodels take weeks to talk through, so a renovation planner on Claude Sonnet 5.6 uses a home-made shortener. It replaces the early discussion with its own short recap and passes the last few exchanges along untouched.

Leaving those recent exchanges untouched is where the design collides with the Claude API's prefix check. Claude Sonnet 5.6 has preserved thinking, and each thinking block sent back is compared with its prefix: `system`, `tools`, and all earlier messages. The thinking in the kept turns was produced about the original early discussion, which the recap has now replaced, so that thinking is invalid. The conflict arises whether code trims, collapses, or summarizes older turns while keeping the latest ones unchanged. Two remedies exist. The developer can let the API write the summary in place of the home-made recap, or can remove the thinking from the turns that are kept.